**Q: I assumed I'd call `create` the first time I give an RBAC group its own Claude Code managed settings, then `update` afterwards. I can't find either method in the Anthropic TypeScript SDK. What am I missing?**

Neither method exists on that resource. The beta `rbacGroups` resource writes the managed settings for one RBAC (role-based access control) group through a method called `set`:

```ts
const settings =
  await client.beta.organization.claudeCode.managedSettings.rbacGroups.set(
    rbacGroupID,
    { ...params },
  );
```

The first argument, `rbacGroupID`, identifies the group, and `params` stands for the request parameters. The call sends POST /v1/organizations/claude_code/managed_settings/rbac_groups/{rbac_group_id} and returns `BetaClaudeCodeRBACGroupManagedSettings`. Besides `set`, the resource has `retrieve`, `list` and `delete`.